A residuals clause so broad that it works as a license to use confidential information is a serious defect in an NDA, as is an intellectual property assignment or license grant hidden in the text. Liquidated damages or penalties, audit rights lacking reasonable scope or notice requirements, a highly unfavorable jurisdiction paired with mandatory arbitration, and a definition wide enough to sweep in public or independently developed material rank alongside them. Any one yields a RED (significant issues) rating under triage-nda, a skill in the legal plugin of Anthropic's knowledge-work-plugins repository.